**Wouldn't a disabled API give 403? I'm getting 400.**

*I assumed "switched off" counted as a permissions failure, but the body says:*

```text
Compliance API is not enabled for this organization
```

The Claude Compliance API reports this state as a 400 with type `invalid_request_error`. Your key is valid. The API is off for the organization, or parent organization, that the key belongs to. You see this before the API is first enabled and again if an administrator turns it off. Enable the Compliance API and resend the request. Every endpoint answers this way meanwhile, except that a linked Claude Console organization with Enterprise Frontier Safeguards keeps certain endpoints working while its parent's API is off.